**Q: We're rolling out MCP tunnels for Claude Enterprise on a handful of clusters, and I'd love for them all to sit under a single certificate authority. Can I get there with setup tokens?**

A setup token doesn't allow several clusters to share one certificate authority (CA). With a setup token, the tunnel stack's setup component is what creates and adds the CA.

Sharing a CA across clusters calls for your own certificates. You create the CA, and an Owner or Primary Owner adds it in claude.ai. From there you choose who handles the server certificate for the stack's proxy. Leave it to the setup component and the CA key is in the deployment; issue it yourself and the key stays in your own certificate system.